A wealth advisor learns that an autonomous AI system will soon recommend moves for her clients. She wants to know what happens if she disagrees with it, cannot explain its advice, or meets a case that is too murky to call.

Anthropic's article "Building AI agents for financial services," dated October 30, 2025, names four requirements for managing real-time risk with AI agents, and they match her worries. Reasoning must be transparent, so that financial professionals can validate it and explain it to clients. Complex or ambiguous financial situations need clear escalation pathways. Advisors need override capabilities that let them reject an AI recommendation when client circumstances warrant it. Finally, fail-safe defaults must prioritize customer protection over operational efficiency. The article's reason is that financial agents often make choices that immediately affect accounts, market positions or regulatory standing.